**The no-error case of a failed prefix check**

The no-error case is one of two results that Claude Fable 5.1, Claude Opus 5.5, Claude Sonnet 5.5, and Claude Haiku 5.5 can give when resent thinking blocks fail the prefix check and the beta setting `prefix_mismatch_behavior` is unset. The prefix check detects changes to the content before a block. In this case the failing blocks aren't removed. They reach the model like any other input, you're billed for them, and Claude works from reasoning about content that has since changed.